**Local transcript storage in Claude Code**

Session transcripts in Claude Code are stored locally, on the machine where the session ran. The lookup for `claude --resume <session-id>` searches projects on the current machine, so running the command on another computer finds no matching transcript and produces `No conversation found with session ID: <session-id>`, followed by exit code 1. The fix is to resume the session on the machine that originally ran it.